Model IDs for Claude in Amazon Bedrock begin with the prefix `anthropic.`, which makes the ID for Claude Sonnet 5 `anthropic.claude-sonnet-5`, character for character. This value is the thing to check when AWS reports that it can't find something your request named. AWS signals that situation with status 404, and Anthropic's Python SDK turns it into a `NotFoundError` that Python prints in the terminal.